**Odd thing in our logs: our server received details of a file from someone who says he never pressed send on claude.ai. Bug?**

That's expected behavior. File checks, in beta for Claude Enterprise organizations, are triggered by attaching a file, not by sending the message. Once a member attaches a covered file, its details go to your AI security server in a request called a file frame: metadata, sensitivity labels, who attached it, and the content if **Send file content** is on.

Your colleague probably assumed that nothing leaves until the message does. Tell your members about this timing so they know the attach step is the moment that counts.